The `cold-start-interview` skill of the law-student plugin, in Anthropic's claude-for-legal repository, writes the student's practice profile, the configuration built from the interview answers. It follows the template at `${CLAUDE_PLUGIN_ROOT}/CLAUDE.md` and keeps the result short because the profile is about one person. The finished file is plain text that the student can read and edit directly, stored at this path:

```
~/.claude/plugins/config/claude-for-legal/law-student/CLAUDE.md
```